"No gaps found for [assets] on [date]" is what a TRES Finance user is told when filtering by asset returns no reconciliation gap rows. A row with a unit price of zero (`unitPrice = 0`) keeps its token gap but shows a dash, "—", in place of the fiat gap. Negative values of `historicalBalance` are left unchanged, with a visual flag for extreme ones. All three behaviors are edge-case rules in tres-recon-gaps, a skill of the TRES Finance plugin for Claude Code.